Lokalise's AI orchestration platform compares translations produced by multiple large language models and selects the best one. The selection is based on factors like the language pair (the combination of source and target languages), the content type and any additional context provided. Lokalise, a localization company, integrated Claude 3.5 Sonnet into this platform, according to its case study on claude.com.